**Five assumptions to check before approving a Claude API latency proposal**

**"Caching can only help, so skip the test."** The seconds gained from prompt caching are sometimes too few to detect. Other levers carry their own catches: a display setting may push back the first text, and an edit to an agent loop may shift the total in either direction. No lever comes free.

**"The arithmetic already proves it."** The Claude task-time equation adds the per-call wait for the first token, the time to generate output and the time outside the model. Being first-order, it ranks candidates without settling them. A prefetch can delay the first token and a smaller model can finish later than a larger one, and neither effect appears until the change is timed.

**"We have no eval, so quality can't be checked."** The `/claude-api build-eval` command builds an eval for a project that lacks one. A change is called a win only once the eval shows quality held and a measurement shows a shorter wait on that workload.

**"It worked for another team, so we can turn it on too."** Lever availability varies by platform. Projects running on a framework such as the Agent SDK or Managed Agents also find many levers set by the framework, with only a subset left to application code.

**"TTFT means the same thing to everyone."** Anthropic's latency optimization guide defines TTFT (time to first token) as the wait for the first token of any kind, thinking included. Many developers apply the term to the first output after thinking, which the guide calls time to first visible output. The proposal's code or logs reveal which one was timed.